# Decision Guide: Set It at Creation or Change It Later?

A Claude Managed Agents session (beta) runs from an agent's configuration. Of that configuration, only `tools` and `mcp_servers` can change once the session has been created. Find the setting you want to alter below.

**Tools or MCP servers.** Update the existing session while it is `idle`.

**The sites that a web tool can reach.** Domain filters are per-tool web settings, so they fall under a `tools` update. After you change `allowed_domains` or `blocked_domains`, the new lists hold for the remainder of that session.

**A different `model`, `system`, or `skills` value from the agent's.** Decide before the session starts. Agent configuration overrides, supplied when you create the session, are how one session runs with values other than those saved on the agent.

**The `inference_geo` pin.** This pin belongs to the agent's model configuration, which cannot change mid-session. There are two moments to handle it. You can set the pin when you save the agent, or you can set or clear it for a single session through a `model` override at creation.

**New system-level guidance partway through.** The configured `system` field stays fixed for as long as the session lives. On models that support it, a `system.message` event appends further system-level guidance while leaving that field unchanged.

| Setting | Changeable on an existing session? |
| --- | --- |
| `tools`, `mcp_servers` | Yes |
| `allowed_domains`, `blocked_domains` | Yes |
| `model`, including `inference_geo` | No |
| `skills` | No |
| `system` | No; append with `system.message` where supported |